Monthly patching reboots the VM behind a bowling league's standings commentator, and each time someone logs in to recreate the in-memory folder where its Idira token is written.

The service that writes the token should create that folder itself. On a VM or bare-metal host using Idira Secure Workload Access (SWA) with Claude Workload Identity Federation, a system service runs `spiffe-helper -config helper.conf` as the same user as the workload. spiffe-helper writes the JWT-SVID, the short-lived token exchanged for Claude API access, under the `cert_dir` set in `helper.conf`, here `/run/swa-agent/anthropic`. Using a tmpfs directory for `cert_dir` keeps the token off disk, but a reboot clears tmpfs.

The fix is to have the service create `cert_dir` when it starts. In systemd, these two settings do it:

```text
RuntimeDirectory=swa-agent/anthropic
RuntimeDirectoryMode=0700
```

Afterward, the developer checks that the workload can read the `token` file in `cert_dir`.